`traceparent`, as received by a developer's MCP server from the Claude API, referenced an MCP client span starting December 15, 2026. API tracing created one of these spans for every request or notification that the API sent to the server, for example `initialize`, `tools/list`, and `tools/call`. This coverage applied in two places: on the Messages API and in Claude Managed Agents sessions.